**Q: How do the merchant agent's skills get loaded when it runs on the Claude Agent SDK?**

In `merchant_agent_sdk`, from Anthropic's commerce-agents repository, skills load through the SDK's `Skill` tool. The function `ensure_project_skills` links `../skills/*` into the runtime directory's `.claude/skills/` folder, which is gitignored, and the options allow the `Skill` tool for those skill names. On the prompt side, the static prompt from `merchant_agent.prompt` carries the same skill index, plus an addition named `SKILL_TOOL_ADAPTER`, defined in `commerce_common/agent_sdk.py`. That adapter points the model at `Skill` instead of `load_skill`, a tool contract this runtime leaves unregistered.